In Claude API latency work, the measured search is the procedure that compares many speed changes, called levers, on a project's eval. It never builds the full grid in which each lever is tried with every other lever, because a full cross of that kind is unaffordable on any real eval. The search advances through an ordered series of stages instead, and it runs that series per workload, so two different workloads each get their own sequence.